**Q: I'd like to try a model ID that isn't in Claude Code's `/model` list. Will adding it wipe out `opus`, `sonnet` and the rest? And can I add three?**

The built-in aliases stay. The `ANTHROPIC_CUSTOM_MODEL_OPTION` environment variable adds one custom entry to the `/model` picker without replacing them, which suits testing a model ID that Claude Code doesn't list by default.

It adds a single entry only. To list several models, in your own order and under labels you choose, use the `modelPicker` setting instead. As for ordering, Claude Code shows the built-in entries first, then the custom entry, and then any `modelPicker` rows you append.